A slide for investors in a sports-statistics research bot is about to claim that pairing two models is proven more accurate than one. The founder bases it on Anthropic's 10-problem BrowseComp comparison, where a Claude Fable 5 orchestrator delegated to one Claude Sonnet 5 worker.

The way those problems were chosen does not support that claim. Starting from a 26-problem slice, Anthropic kept the ones where the delegated configuration was right in all 5 runs and Claude Fable 5 alone was right in both archived runs. The 50 delegated runs reported are the very runs used for selection, so their perfect record is built in. Only Claude Fable 5 alone was run again, and it was right in 68 of its 70 runs, archived and new.

The comparison measures cost on routine, reliably solved work. For accuracy, the founder needs fresh runs of both configurations on the bot's own questions.